The editor offers several classes named `Message` when a developer adds Claude to a Java pharmacy shelf-label generator, and picking the wrong one breaks the build. She needs the exact package for each type in a basic request.

In the Anthropic Java SDK, five imports cover a simple call to the Claude API. `AnthropicClient`, the type of the client variable, is in `com.anthropic.client`. `AnthropicOkHttpClient`, which creates the client, is in `com.anthropic.client.okhttp`. The remaining three share the package `com.anthropic.models.messages`: `MessageCreateParams` for the request, `Message` for the response, and `Model` for constants such as `Model.CLAUDE_OPUS_5_6`.

```java
import com.anthropic.client.AnthropicClient;
import com.anthropic.client.okhttp.AnthropicOkHttpClient;
import com.anthropic.models.messages.Message;
import com.anthropic.models.messages.MessageCreateParams;
import com.anthropic.models.messages.Model;
```

For these to resolve, the project needs the dependency `com.anthropic:anthropic-java:3.27.0` and Java 8 or later.